After slicing Voyage AI Matryoshka embeddings (vectors holding coarse-to-fine representations) down to their leading dimensions, each row has to be made a unit vector again. Dividing by the row's Euclidean norm does that, but a zero norm would mean division by zero, so it should raise a `ValueError`. In this Python example, which shortens `voyage-code-4` vectors to 256 dimensions, that job belongs to `embd_normalize`.

```python
import numpy as np
import voyageai

vo = voyageai.Client()  # reads VOYAGE_API_KEY


def embd_normalize(v: np.ndarray) -> np.ndarray:
    row_norms = np.linalg.norm(v, axis=1, keepdims=True)
    if np.any(row_norms == 0):
        raise ValueError("Cannot normalize rows with a norm of zero.")
    return v / row_norms


embd = vo.embed(["Sample text 1", "Sample text 2"], model="voyage-code-4").embeddings
short_dim = 256
resized_embd = embd_normalize(np.array(embd)[:, :short_dim]).tolist()
```